A Claude Console account is the first prerequisite for using Claude Managed Agents (beta) on the Claude API. You sign up at https://platform.claude.com/ or sign in to an existing account, then choose how to authenticate. This path is specific to the Claude API. Users of Claude Platform on AWS or Claude Models on Google Cloud (Anthropic managed) follow their own platform's setup steps instead, and adapt examples written for the Claude API.